**In my hillclimb report I'd like a PDF to show up right at the step of the transcript that produced it. Possible?**

Put it in the optional `attachments` array of that `Turn`. In the hillclimb state schema (v2), this field holds artifacts produced or consumed at a turn, such as files the model wrote or generated plots, and the report renders them below the turn's content.

```json
{
  "role": "assistant",
  "content": "The summary is ready.",
  "attachments": [
    { "kind": "pdf", "ref": "out/summary.pdf", "alt": "Generated summary" }
  ]
}
```

Each `Attachment` has a `ref`: a path relative to the flow root, a data: URI or a URL. `kind` is inferred from `ref` if omitted. Paths under 2 MB are inlined at build time, and larger files become a download chip.